**Supplying your own Claude Code or Bun binary to the Claude Code Base Action**

When a GitHub Actions workflow should run a custom build of Claude Code, or a custom Bun executable, the Claude Code Base Action can be pointed at either one. For Bun, the path is set in `path_to_bun_executable`. For Claude Code, it is set in `path_to_claude_code_executable`, where a bare name containing no slash is searched for on `PATH` and nowhere else. Neither input is required, and each is empty (`''`) by default.